Examiner methodology and training on real-world trademark outcomes are the two foundations that Haloo claims for its trademark search. The company sets the result apart from a knockout search and describes it instead as a deep, full clearance search for conflicting marks. These claims appear on the Claude marketplace listing named Haloo Trademark Clearance, which brings Haloo's search into Claude.